When a regional newspaper bought a sports-stats site, it inherited an agent built on the Claude Agent SDK along with many saved conversations. The plan is to resume them under the newspaper's organization and later on a different cloud platform.

Preserved thinking, the rules for reusing the thinking blocks that hold Claude's earlier reasoning, treats a move to another account or cloud platform like a model switch: keep sending the full history, thinking blocks included. If the blocks came from Claude Fable 5.2, Claude Mythos 5.2, Claude Opus 5.6, Claude Sonnet 5.6, Claude Sonnet 5.5 or Claude Haiku 5.5 and the new account isn't the producing account or a linked one, the API drops them unbilled, and the drop doesn't fail the request.

The SDK adds a warning. In the Claude Agent SDK and in Claude Code, a conversation from another organization can get a 403 error.